**Removing `knowledge`**

In the SRE agent breakout of Anthropic's `agent-sdk-workshop`, the `knowledge` component is what lets the agent check past post-mortems, the write-ups of earlier incidents in the mock data. Once `knowledge` is removed, the agent can no longer consult them. The suggested experiment asks whether the agent then misses the pattern from the mock Feb 14 incident while it investigates the checkout alert.